**Q: Smallest working structured outputs config for the Claude API, please. One string field.**

This fragment of a Messages API request body asks for an object with a single required string, `city`, and no other keys:

```json
{
  "output_config": {
    "format": {
      "type": "json_schema",
      "schema": {
        "type": "object",
        "properties": { "city": { "type": "string" } },
        "required": ["city"],
        "additionalProperties": false
      }
    }
  }
}
```

Note the nesting: `output_config` contains `format`, and `format` contains `type` and `schema`. Before your code trusts the result, confirm that the response's `stop_reason` equals `end_turn`, then read the JSON out of the last `text` block. A response that stopped for a different reason may carry partial JSON or none at all.